`"refusal"` is the `StopReason` value on a Claude API response whose request was declined. Such a request stops at that point unless the developer opted in to refusal fallbacks, which let a different model serve it. The Anthropic C# SDK has two opt-in routes. One is `Fallbacks`, a server-side beta parameter on the request, documented only for the Claude API and Claude Models on Google Cloud (Anthropic managed). The other is `BetaRefusalFallbackHandler`, placed in the client's `Handlers`, which a `claude-sonnet-5-5` request that sends `between_tools` cannot use.